To treat `AGENTS.md` as project instructions, a Claude Code plugin has four moments to act on: when a session begins, when the engine gathers the instruction files for a context, when a forked agent is spawned, and when the model reads a file. Those moments correspond to the engine events `session.start`, `prompt.context`, `agent.spawn` on `fork: true` and `tool.call` on `Read`. These are the four events hooked by agents-md, a mod that ships inside Claude Code, with its source in `mods/agents-md` of the anthropics/claude-code repository.